Twenty minutes of clicking through platform.claude.com have given a developer plenty of specifications for Claude Sonnet 5: a 1M-token context window, 128K tokens of maximum output, $2 per million input tokens. He builds a conversation-practice app for adults learning Portuguese, and for a meetup talk about it he wants a slide on how the underlying model was checked for safety. None of the specification tables cover that.

The document he is after is the Claude Sonnet 5 system card, in which Anthropic documents the model's safety evaluations. It is hosted on anthropic.com, not on the Claude Platform docs domain, at https://www.anthropic.com/claude-sonnet-5-system-card. He can read the evaluations there and cite that address on his slide. This card is about Claude Sonnet 5 specifically, a legacy model that is still available, and Claude Sonnet 5.6 is a different, newer model.